Yusuf is writing a small integration that posts a message whenever someone alters the labels, such as cost codes, that his company puts on Claude projects. His first draft says only "a label changed", which helps nobody.

These labels are tag keys. The Compliance API feed (`GET /v1/compliance/activities`) records a change to one as a `claude_project_tag_key_updated` activity, and the `action` field says what changed. It takes one of seven values:

- `archived`
- `unarchived`
- `prompt_on_new_projects_updated`
- `allow_on_chats_and_sessions_updated`
- `require_on_chats_and_sessions_updated`
- `allowed_values_changed`
- `unspecified`

Yusuf filters with `activity_types[]=claude_project_tag_key_updated`, writes one message per action, and gives `unspecified` a generic wording. `claude_project_tag_key_id` tells him which key was affected. Edits to the entries on a key's list of accepted values arrive under a separate type, `claude_project_tag_key_values_updated`.